"Which permission goes in the template?" asks an engineer at a parking-garage operator. She maintains infrastructure templates for two clouds and must provision the process that executes an agent's tool calls on company machines.

That process is the worker for a Claude Managed Agents self-hosted environment, and the grant it needs differs by platform.

On Claude Platform on AWS, she attaches the managed policy `AnthropicSelfHostedEnvironmentAccess` to the worker's principal, the identity that the worker runs as.

On Claude Models on Google Cloud (Anthropic managed), she grants `roles/claude.user` on the project. That role covers every workspace in the project, so it cannot confine the worker to a single one. Teams needing separate access each get their own project, which also means their own Anthropic organization.

Her template shouldn't include a Console-generated environment key for either cloud, as those keys work on neither.